A comic-book studio's assistant routes requests among several Claude models, and its page-colouring tool runs for minutes. The router needs an allowlist of models that can keep working while that tool is busy.

The feature is async tools on the Messages API, where a slow call is first answered with a `tool_result` block marked `status: "running"`. Supported models are:

- Fable: `claude-fable-5-2`, `claude-fable-5-1`, `claude-fable-5`
- Mythos: `claude-mythos-5-2`, `claude-mythos-5-1`, `claude-mythos-5`
- Opus: `claude-opus-5-6`, `claude-opus-5-5`, `claude-opus-5`, `claude-opus-4-8`
- Sonnet: `claude-sonnet-5-6`, `claude-sonnet-5-5`, `claude-sonnet-5`
- Haiku: `claude-haiku-5-5`

The Claude API offers async tools on all fourteen, but other platforms can offer a subset. Claude Platform on AWS, for example, has no Mythos model for the feature, and Amazon Bedrock (bedrock-runtime) lacks Claude Mythos 5. The allowlist should be kept per platform.